In the findings format of the `tres-report-analyzer` skill, part of the TRES Finance plugin for Claude Code, the first two groups of a report summary have set meanings. "Red flags" covers failed checks, large discrepancies, missing data and failed syncs, and the group is included only if the TRES Finance report contains any. "Key metrics" covers what the skill calls "the headline numbers": total value, count, and gains/losses.